# Design note: rolling out Claude across an organization

An administrator planning a Claude rollout faces separate questions about infrastructure, administration, and shared setup. Different products address each one.

## Where inference runs

Model inference is the step in which the model computes its responses. An organization that wants Claude to run through its own cloud provider uses **Claude on third-party platforms**. It delivers the full Claude Desktop experience with inference through one of these routes:

- Google Cloud's Agent Platform
- Amazon Bedrock
- Microsoft Foundry
- a gateway that the organization operates

This option includes **Cowork**, the desktop product in which a person gives Claude a goal and returns to finished work such as synthesized research, organized files, or polished documents.

## How a government agency administers access

Agencies set up and manage Claude with **Claude for Government**, which covers administration of tenants, organizations, seats, and credits. Onboarding instructions for agency staff should omit self-registration: the agency's administrators arrange access, so users have no need to create an account.

## How a team gets the same setup

To distribute a ready-made configuration to a whole team, use **plugins**. A plugin is a shareable package that bundles skills (reusable instructions, scripts, and resources for a task), connectors (access to tools and data), and more. Plugins are made for chat, Cowork, and Claude Code, the agentic coding tool for the terminal and IDE.